An integration written today against the Plugins API (Claude Enterprise organizations only) may later receive an error whose detailed cause it has never seen. The HTTP status is the guide in that case: a `400` with an unknown cause is processed as a `400`, and a `503` with an unknown cause as a `503`. This rule exists because more values of `error.details.error_code` might be introduced alongside known ones such as `scan_pending` and `plugin_name_taken`.